**A "remove blanks" filter and its two outcomes**

A cleanup step that discards content with no visible text can damage a Claude API conversation in one of two ways on preserved thinking models like `claude-sonnet-5-5`. If it catches only part of the blank-looking thinking, the resulting hole invalidates the thinking that follows, and the request can get a 400 error. If it catches all of it, the reasoning is lost to Claude. The blocks at risk are thinking blocks with `"thinking": ""`, whose `signature` still contains the encrypted reasoning.